Priya joined a small backend team and inherited a repository whose notes for Claude had been written months earlier. Nobody was sure whether those notes still matched the code, and useful discoveries from recent work had never been written down. She wanted one tool that could check the notes and help add to them.

The Claude marketplace lists a plugin for this job, called CLAUDE.md Management, at claude.com/marketplace/plugins/claude-md-management. CLAUDE.md files hold the project memory that gives Claude context about a codebase. The plugin provides tools to maintain and improve them in three ways: it audits their quality, captures learnings from sessions, and keeps project memory current. Priya can start an audit by saying "audit my CLAUDE.md files", and she can run `/revise-claude-md` after a productive session to record what was learned.